Ten minutes after an admin at a car-wash chain blocked Claude from calling remote tool servers, the loyalty app's assistant was still fetching wash-package prices from one. The developer suspected that the change hadn't saved.

A delay like this is expected. The control is **Allow access to the MCP connector**, found on the **Capabilities** page of the Claude Console (https://platform.claude.com/settings/capabilities). It decides whether the organization may use the MCP connector, the beta feature that lets the Messages API reach remote Model Context Protocol (MCP) servers without a separate MCP client. An organization admin changes it, its default is on, and a new value can take up to an hour to apply. The developer should wait out that hour before testing again. The setting exists only on the Claude API, Claude Platform on AWS, and Claude Models on Google Cloud (Anthropic managed).